**Q: A code sample has `passWord` in `ZoomMtg.join()`. That's a typo for `password`, surely? And what are the other token fields next to it?**

A: It is not a typo. In Client View, the full-page form of the Zoom Meeting SDK for Web, the meeting password parameter is `passWord` with a capital W. The lowercase `password` belongs to Component View, the embeddable form, which has a different API.

The Zoom plugin's zoom-meeting-sdk-web skill lists four authentication parameters for `ZoomMtg.join()`, all strings:

- `passWord`: the meeting password.
- `zak`: the host's ZAK token, required to start a meeting.
- `tk`: the registration token, if one is required.
- `obfToken`: the App Privilege Token for the 2026 requirement. A notice in the skill labeled March 2026 says that apps joining meetings outside their account will require this token or a ZAK token.